**Swapping the system prompt on a Claude Managed Agents agent via Ruby: is sending the ID and the new text the whole call?**

Send the agent's `version` as well. The ID goes first as a positional argument, followed by `version:` and the field you are changing, which for the system prompt is `system_:` with a trailing underscore.

```ruby
updated_agent = client.beta.agents.update(
  agent.id,
  version: agent.version,
  system_: "You are a helpful coding agent. Always write tests."
)
puts "New version: #{updated_agent.version}"
```

Here `agent` is the existing agent object, so `agent.version` is the version that you already hold. Because versions are immutable, the change produces a new one, and `updated_agent.version` on the returned object reports it.